The no-connection time limit for Claude Desktop SSH sessions lets an administrator restrict how long Desktop's processes run on a Linux remote machine while nothing is connected. Those processes are Claude Code and the Desktop helper that it runs under. The helper otherwise stops when Desktop hasn't connected for 30 days. The instructions for this limit are in a guide written for third-party providers, but the limit also applies when users sign in with a Claude account.